**Issues and pull requests compared: contributing to the Bedrock prompt engineering tutorial**

The contributing guidelines for the Amazon Bedrock edition of Anthropic's Prompt Engineering Interactive Tutorial, in the anthropics/courses repository, cover two public channels on GitHub. An issue describes a bug or suggests a feature. A pull request offers changed files from a fork, the contributor's own copy of the repository.

The two channels make different requests about content. For an issue, the guidelines want breadth: the reporter should include as much information as possible. Especially useful are a reproducible test case or series of steps, the version of the project's code in use, any modifications the reporter made that are relevant to the bug, and anything unusual about the environment or deployment.

For a pull request, the guidelines want a narrow scope. The contributor should focus on the specific change. As the maintainers put it, "If you also reformat all the code, it will be hard for us to focus on your change."

A pull request also follows a numbered sequence. The contributor forks the repository, modifies the source, ensures local tests pass, and commits to the fork using clear commit messages. The pull request is then sent with answers to any default questions in the interface. Afterward the contributor pays attention to any automated CI (continuous integration) failures reported there and stays involved in the conversation.

Existing issues are also where a would-be contributor can find work. The project uses GitHub's default issue labels (enhancement, bug, duplicate, help wanted, invalid, question, wontfix), and the guidelines suggest starting with any issue marked 'help wanted'.